**"Today's actions" in `daily-production-report`**

"Today's actions" is the part of the Claude for Manufacturing `daily-production-report` page with one row per exception that needs someone. A row gives the issue, its impact, the next step, the owner role and the type. The type is a decision (waiting on an approval), an investigation (something to find out first) or an observation (no action today). For owner, the row uses the role named in the plant's source data, otherwise *"suggested: <role>"*, and never a person's name the data does not hold. With nothing waiting, the page says *"No decisions waiting today."*